**Worked Example: Caching a Conversation with Claude on Amazon Bedrock**

A user asks Claude to summarize a long text, Claude replies, and the user writes again. The application wants to keep the processing of this exchange with prompt caching, the feature that stores Claude's work on messages for reuse in later requests.

A cache point, the part that marks the end of the cached content, covers more than the message that holds it. It reaches back across earlier messages, assistant messages included, so a whole conversation history can be cached up to a chosen point. Here the conversation has three messages:

1. A user message with the summarize request and the long text.
2. An assistant message with the summary.
3. A second user message that ends in a cache point.

The third message is built in Python by listing the `cachePoint` part after the text part in `content`:

```python
user_message = {
  "role": "user",
  "content": [
    {"text": "..."},
    {"cachePoint": {"type": "default"}}
  ]
}
```

When this request runs, Claude caches its work on all three messages, because all three sit before the cache point. The second user message can be short. The 1024-token minimum given in the Claude with Amazon Bedrock course applies to the sum of all messages and parts ahead of the cache point, so the long text in the first message counts toward it.

Suppose the next request repeats these three messages unchanged and adds new content after the cache point. Claude reads the cached work for the three messages. The added content is processed normally and is not stored in the cache, since it lies after the marker.